**`$ARGUMENTS`, `$1` and `$2` in custom slash commands**

`$ARGUMENTS` is a placeholder for use in the prompt of a Claude Agent SDK custom slash command, which is a prompt template stored as a markdown file in `.claude/commands/`. It stands for the full argument string that the user passes along with the command. `$1`, `$2` and so on are the positional alternatives, each standing for a single argument by its position. In the query below, `$ARGUMENTS` refers to `this is a test`.

```text
/slash-command-test this is a test
```